**Q: I teach statistics and have years of handwritten lecture notes. Is there any guidance from Anthropic on getting them typed up without learning to typeset every formula myself?**

Yes. Claude Academy has an education use case titled "Create custom course materials," listed as a 10-minute exercise, that covers this job. It shows educators how to give Claude their handwritten equations and notes and get back a formatted LaTeX document, with no manual typesetting. LaTeX is the markup language in which the document's text, equations and layout are written. The worked example follows a math professor who converts handwritten integration notes into a textbook-style chapter. You describe the materials you want, upload your notes to a Claude chat, review what Claude produces, and refine it with follow-up prompts.